Cells showing `#DIV/0!`, `#VALUE!`, `#N/A` or `#REF!` contain spreadsheet error values. Garbled text like `â€™` or `Ã©` is mojibake, and it is classed as an encoding problem along with non-printing characters. Both groups are on the list of things Claude looks for when it runs clean-data-xls, Anthropic's skill for cleaning messy spreadsheet data in the anthropics/financial-services repository on GitHub.